**Our logs from early December 2026 show 400 `Invalid claude_gen_file_id format` errors from the Compliance API. How do I get those files, and do I have to rewrite the exporter?**

Those errors came from a bug that lasted until December 11, 2026, in which the generated-file download and metadata endpoints rejected IDs starting with `claude_file_`. Recovery depends on what you kept. With the rejected IDs in hand, simply retry them. Without them, export the chats again and download whichever files you're missing. As for the exporter, an integration that sends these IDs to the file endpoints needs no change, because the endpoints now accept every ID in a chat message's `generated_files` array.